# Prompt review: the Claude Cowork engagement survey prompt, clause by clause

This is the recommended prompt for turning employee engagement survey comments into a People brief in Claude Cowork:

```
Theme the open-text survey responses, segment by team and tenure where the data allows, and separate loud-minority comments from broad signal. Output a one-page People brief: the top three themes, two or three supporting quotes per theme, and a draft 30-day action plan for each. Never attribute a quote to an individual.
```

**"separate loud-minority comments from broad signal."** This clause sets the weighting rule. A loud minority is a small group that writes forcefully about a topic, and broad signal is a topic that many people raise. The wording tells Claude to weight each theme by the number of distinct respondents who mentioned it. The intensity of a few comments is not the measure.

**"a draft 30-day action plan for each."** Requesting an action for every theme changes what the readout is for. A leader can commit to a draft plan during the meeting, whereas a bare finding tends to be something to file.

**"Never attribute a quote to an individual."** The brief includes two or three quotes under each of its three themes, and this sentence tells Claude to leave names off them. The privacy rule is stated explicitly in the prompt, not left as an assumption.

**The output shape.** The middle sentence fixes the length at one page and the count at three themes. The first sentence qualifies its segmentation request with "where the data allows," so team and tenure breakdowns are asked for only when the data supports them.